**I'd like Claude Code to work the other way around: Enter for a new line, Shift+Enter to send. Is that a terminal setting?**

It's a Claude Code keybinding rather than a terminal setting. Open your Claude Code keybindings file, which controls the keys that Claude Code responds to, and map two actions:

- `chat:newline`, for inserting a newline
- `chat:submit`, for submitting the message

Mapping these lets you swap the behavior so that Enter inserts a newline and Shift+Enter submits. The same approach binds newline to a different key of your choice. Before making Shift+Enter your submit key, keep in mind that Shift+Enter support varies by terminal emulator.